**`Found N errors` and `Validation failed`**

Output reading `Found N errors` and `Validation failed`, together with exit code 1, means that Claude Code's validator found problems in the plugin or marketplace you pointed it at. You reach that validator in two ways: from a shell prompt as `claude plugin validate <path>`, or from inside a Claude Code session as `/plugin validate <path>`. After each correction, validate the same path again, and stop when the output shows no errors.